An engineer maintaining a control-room display has Zoom video frames arriving in a callback and wonders whether he can simply repaint his Qt widget from there. The Linux Qt example in the partner-built Zoom plugin (anthropics/knowledge-work-plugins) takes a different route: it hands the update to the Qt main thread. Inside the Zoom Video SDK frame callback, `onRawDataFrameReceived`, the converted `QImage` is captured in a lambda and passed to `QMetaObject::invokeMethod` with `Qt::QueuedConnection`. Going through Qt's event system this way makes the UI update thread-safe. Here `m_videoWidget` is a `QtVideoWidget*` member, and its `updateFrame` method stores the frame and triggers a repaint.

```cpp
QMetaObject::invokeMethod(m_videoWidget, [this, frame]() {
    m_videoWidget->updateFrame(frame);
}, Qt::QueuedConnection);
```